**Block requests that mint new credentials** is a checkbox in Claude Tag's **Connect a Google Cloud identity** dialog, and it is selected by default. With it on, Agent Proxy, the component that attaches the Google credential to Claude's requests, refuses calls to Google endpoints it recognizes as creating keys, tokens, or other credentials. The refusal applies even where IAM would allow the call. The block is best effort: it may miss some calls that create or read keys, passwords, or tokens, and it doesn't replace least-privilege IAM.